"Fix my cover letter," Tobiah wrote to Claude, and Claude asked which job it was for. He answered, got another question about tone, answered that, and then noticed that he had pasted an old draft. Four messages were gone before any editing began.

Two habits help Tobiah spend fewer messages against his Claude usage limits. The first is being specific and concise: each message should carry clear, detailed instructions or questions, include relevant context so that Claude understands the need, and avoid vague wording that may require clarification. The second is reviewing the prompt for clarity and completeness before sending it, which reduces the need for follow-up messages. A better opening names the role, the desired tone and the length, and includes the correct draft. A brief reread before sending would have caught the outdated version.